**`enforce_local_only_bind` in commerce-agents**

`enforce_local_only_bind` lives in `commerce_common/mcp_server.py` in the anthropics/commerce-agents repository and enforces the binding rule for the reference MCP servers. Under that rule the servers bind to loopback, the interface reachable only from the same machine. There is one exception: an environment variable can state that an authenticating gateway is in front of the servers. The commerce-trust-safety skill in the commerce-builder plugin lists this as rule 18.